**I've run CrowdSec for a while. I assume the CrowdSec entry in the Claude marketplace only walks you through installation, so it's no use once things are running?**

That assumption is mistaken. The CrowdSec listing on the Plugins page of the Claude marketplace (claude.com/marketplace/plugins) calls itself an operational skill, and installation is just one of the four activities it names. The other three are configuring, operating and debugging CrowdSec, so its stated scope extends to a deployment that is already in service. The listing also names parts of CrowdSec that the skill covers, including cscli, LAPI/CAPI, the hub and bouncers. Those four are examples from the description and are not the complete list of covered areas.